A Ruby program that keeps its Claude API key in the `ANTHROPIC_API_KEY` environment variable does not need to hand that key to the client in code. The client can be built with no arguments:

```ruby
require "anthropic"

anthropic = Anthropic::Client.new
```

This works because the Anthropic SDK for Ruby uses `ENV["ANTHROPIC_API_KEY"]` as the default value of the `api_key` argument to `Anthropic::Client.new`.